Telling one agent from another takes two claims when your authorization server handles workload authorization grants from Claude Managed Agents (beta, by request). One is the customer's issuer URL, and the other is the identifier for the agent itself. Use them as a pair: `iss` plus `sub`. Keep the `nickname` claim out of every authorization decision, even though the grant JWT may include it.